**Inviting someone to try an app that hasn't launched**

If a developer asks another person to link a Linked billing app (beta; it lets a customer's Claude organization pay for Claude API requests) while the app is not yet live, that person can do it only after one step. Their Claude email address has to be entered on the app first. The place it goes is the app's **Test users** list, and until the app is live, linking is limited to the people on it.